**Avoiding replacement of a running MCP tunnel stack**

A running Claude Enterprise MCP tunnel stack has its containers replaced, and may have its files overwritten, when a second Docker Compose install on the same host takes the same name. Before preparing a deployment directory, check whether a tunnel stack on that host already runs from a directory called `mcp-tunnel`. Where one does, choose a different install name for the new deployment.